For a business on NetSuite, the financial year end may be the one locale value that a skill still has to ask about. The currency and locale rule in Anthropic's Small Business plugin explains that this date comes from the accounting-period setup, and it directs skills to put the question to the owner when the connector does not expose it. Country and base currency are found on the subsidiary record, which skills read through `ns_getSubsidiaries`.